A student who can't see an item's picture has only the question stem, the choices and the figure's `<title>`/`<desc>` text to go on. If those don't reveal the correct choice, the figure is missing a description, so Claude supplies the text and runs the check again. That is one of two causes when no choice on a multiple-choice item can be defended; the other is a wrong answer key, which means reworking the item. Both diagnoses belong to Gate A of k12-check-for-understanding, a skill in Anthropic's anthropics/k12-teacher-skills repository.